`output_format` is replaced by `output_config.format` when Messages API code moves from Claude Opus 4.5 or 4.1 to Claude Opus 5.6. The SDK spellings are `output_config.format_` in Ruby, `outputConfig.format` in Java and PHP, and `OutputConfig.Format` in C# and Go. Code from both models must also remove prefilled assistant turns. Claude Opus 4.1 code has two further steps: handle the `model_context_window_exceeded` stop reason, and update the text editor tool if it uses an earlier version.